**Cleaning up after test runs**

Mei, a QA engineer, finds that her test suite leaves setups behind after every run. Her cleanup script should archive the ones tied to releases and remove the throwaway ones.

These setups are environments, which the Anthropic Python SDK manages in its beta namespace with `client.beta.environments`:

- `create(**params)`: POST /v1/environments
- `retrieve(environment_id)`: GET /v1/environments/{environment_id}
- `update(environment_id, **params)`: POST /v1/environments/{environment_id}
- `archive(environment_id)`: POST /v1/environments/{environment_id}/archive
- `list(**params)`: GET /v1/environments
- `delete(environment_id)`: DELETE /v1/environments/{environment_id}

The first four return a `BetaEnvironment`. Listing returns the paginated `SyncPageCursor[BetaEnvironment]`, and deleting returns `BetaEnvironmentDeleteResponse`.

```python
# client is the Anthropic Python SDK client
page = client.beta.environments.list()
archived = client.beta.environments.archive(release_environment_id)
deleted = client.beta.environments.delete(throwaway_environment_id)
```

Since `archive` and `delete` return different types, Mei's script handles their responses separately.